**Question: I found `client.beta.webhooks` in the Python SDK, so presumably my deploy pipeline can register a Managed Agents webhook URL through it?**

It can't. There is no programmatic API yet for creating or managing Managed Agents webhook endpoints, so a pipeline has nothing to call. The method you use in that namespace, `client.beta.webhooks.unwrap()`, works on the receiving side: it verifies an incoming delivery and returns the parsed event.

Registration is a manual step in the Console, under Manage -> Webhooks. There you enter the URL (HTTPS, port 443, publicly resolvable hostname), choose the event types, and copy the `whsec_` signing secret, which appears only once. Your pipeline can still deploy the handler and supply that secret as `ANTHROPIC_WEBHOOK_SIGNING_KEY`.